A finance partner at a subscription business is tired of seeing three versions of the same headline number in three decks. One analyst uses the calendar month, another the last week, and nobody agrees on the source table.

When the data-context-extractor skill from Anthropic's Data Analyst plugin builds a new data analysis skill, its key metrics question targets exactly these differences. Claude asks: "What are the 2-3 metrics people ask about most? How is each one calculated?" It is to listen for exact formulas, and the skill's own example is ARR = monthly_revenue × 12. It also listens for the tables and columns that feed each metric, and for time period conventions such as trailing 7 days or calendar month. The generated skill keeps KPI calculations in `references/metrics.md`, so the finance partner's agreed definitions have one place to live.